**EKS track prerequisites for Claude apps gateway on AWS**

The EKS track runs Claude apps gateway, a private HTTPS endpoint between Claude Code and Amazon Bedrock, on Amazon EKS. It needs `kubectl` and `eksctl` installed locally. It also needs an existing EKS cluster with an IAM OIDC provider and the AWS Load Balancer Controller installed. That cluster must be on `$VPC_ID` so pods can reach the RDS private endpoint. The `claude-gateway-db` security group must admit the cluster's pod or node security group in place of `$GW_SG`, the group that the ECS Fargate tasks use. The setup is a working example, not a supported production deployment.